**Q: My users often pause for twenty minutes between messages. Do I need something other than `ephemeral` so Claude's cache outlasts the gap?**

A: There is no other type to switch to: `ephemeral` is the only cache type that Claude prompt caching supports, written like this on the Messages API:

```python
cache_control={"type": "ephemeral"}
```

What you can change is the lifetime. An entry lasts 5 minutes by default, which is shorter than your users' pauses. Setting the 1-hour duration gives the entry a longer life that covers a twenty-minute gap. The cache type stays `ephemeral` in both cases; the choice you are making is between the default 5 minutes and the 1-hour duration.